**Q: I'm building an LLM scanning harness and plan to pass the finder's full conversation to the agent that verifies its bugs. More context is better, right?**

Not for this handoff. Anthropic's guide "Using LLMs to secure source code" recommends keeping the verifier agent independent of the discovery agent that reported the bug. Run it in a fresh container with no shared filesystem and no conversation history, because a verifier exposed to the finder's reasoning may simply agree instead of testing the claim.

Give it only two things: the proof of concept or written finding, and the codebase. With those it can search for mitigations the finder missed, such as upstream validation, auth gates, type constraints or unreachable code.